**The leftover file in the downloads folder**

Claude is finally answering questions about fleet data through the company's Google Cloud perimeter. Beatriz, the admin at a van rental firm, still has the JSON key file on her laptop. She was going to keep it as a backup and generate a second key for a colleague's tests.

Both habits add risk for the BigQuery connector in Claude Tag, where members mention `@Claude` in channels. With the VPC Service Controls ingress rule in place, a request authenticated with any valid key of Claude's service account passes from any source, so the perimeter doesn't stop a leaked key. Once the connection works, Beatriz should delete the key file that Google Cloud downloaded to her machine and create no more keys for that service account. Agent Proxy holds the key she uploaded, and Claude never sees it.